**Returning stdout and stderr to Claude after a shell command**

After an application has executed a shell command that `claude-opus-5-6` requested through the Claude API, both output streams go back to the model. Standard output (stdout) and standard error (stderr) are sent together inside a `tool_result` block. Two things can happen next: Claude asks for a further command, to be run in the same session, or it answers with text. This exchange of request, execution and result is the single round trip that makes up every call to the bash tool, `bash_20250124`.